**Why would an application on behalf of my company want my selfie? And does anyone else have to be named?**

The selfie is for verifying your identity as the applicant. When you apply from a software vendor's link for zero data retention or Enterprise Frontier Safeguards (in beta), you provide a government ID and a selfie, unless you have already verified your identity in Anthropic's Verification Portal, the site where the application happens.

You also name a security contact, which your Security team supplies. This contact must be reachable 24/7 and must be on your company's email domain, so an address on any other domain won't meet the requirement.